**Q: My understanding is that Claude Code sessions can't message each other when you run through Bedrock. Is that still the case?**

That understanding is out of date. Claude Code 2.1.248 (August 27, 2026) added cross-session messaging on Bedrock, Vertex, and Foundry. Cross-session messaging is the feature that lets one Claude Code session send messages to another, and it involves the `SendMessage` and `ListAgents` tools. The same release also added it for setups where telemetry is disabled.

The scope of the addition was sessions on the same machine. Two Bedrock sessions running on your laptop fall within what 2.1.248 added, while sessions on two different computers were not part of that change. Confirm with `claude --version` that you are on 2.1.248 or later.